# Preflight checklist for axt-verify events FILE

`axt-verify events FILE` takes Access Transparency events that you exported from the Compliance API Activity Feed and proves that those copies are still committed in the transparency log (beta) under its current checkpoint, the latest signed statement of the log's contents. It works at any later date, so keep your exports.

**Before running**

- [ ] The file covers one organization. An event whose `organization_uuid` differs from `--org` fails with exit status `1`. A parent organization splits a multi-child export and verifies each part separately:

```bash
axt-verify --org "$CHILD_A_UUID" events child-a-export
axt-verify --org "$CHILD_B_UUID" events child-b-export
```

- [ ] The events can be rebuilt into leaves (log entries). A documented field that is not a string, a duplicated field name, or a missing or unrecognized Access Transparency `type` fails the event with status `1`.
- [ ] Other activity types may stay in the file. Those rows are skipped.

**Reading a missing proof**

| Situation | Exit status |
|---|---|
| No published checkpoint covered the event's index within the wait | `3`: incomplete, run again |
| The index was already covered when the check started, yet no inclusion proof arrived before the wait ended | `1` |
| The proof was refused with `400`, `401`, or `403` for an event the feed served | `1` |
| The proof names a different `leaf_index` than requested | `1` |

An event reported as not yet covered on two runs at least a day apart is treated as a verification failure. Status `3` also results from network errors, rate limiting or server errors that outlast the retries, or from an unexpected response.

**After running**

- [ ] Remember that the command never re-reads the feed. To notice an older event changed or removed on the feed, re-export the same range and compare it with the kept file.